A biomedical engineer is asked to hand the protocol team a technical summary of an implantable stimulator and does not know how much detail they need. Section 6.1.1 of the FDA Clinical Protocol Template, part of the clinical-trial-protocol skill in Anthropic's anthropics/healthcare repository, lists what a device study should include. Three items carry no condition: the device size(s), the device model(s), and a description of each component. Three more are marked "if applicable": device settings and programming, the duration of implant or exposure, and the frequency of exposure. Because her stimulator is programmable and stays implanted, she supplies its settings and how long it remains in place, along with how often it delivers exposure. A simple non-programmable device would omit the settings, since they would not apply.